Getting budgets to land where an advertiser wants them requires pacing spend, and the Claude marketplace listing for Adspirer Social Ads says the agent does this for Meta and TikTok campaigns. The listing adds that it "shifts money toward what's converting, and flags anything that needs a human call." Bids and bid strategies are also among the things Adspirer Social Ads is said to manage.